The vault-level archive call in Claude Managed Agents (beta) covers every credential that the vault holds:

```
POST /v1/vaults/{id}/archive
```

A vault collects one end user's credentials, and archiving it cascades to all of them. Their secrets are purged, while the records are retained for auditing. Webhook subscribers receive `vault.archived`, and a `vault_credential.archived` event is also emitted for each underlying credential.